**Paging through all events of a Managed Agents session on Amazon Bedrock**

Reading every event of a Claude Managed Agents session on Amazon Bedrock (beta) may take several requests. Each response places its events in `data` and, while more remain, includes an opaque cursor beginning with `page_` in `next_page`. Send that value back in the `page` query parameter and stop once a response has no `next_page` field. The endpoint for this is List Events:

```
GET /anthropic/v1/sessions/{session_id}/events?page={next_page}
```